**How to use Claude Code fullscreen rendering in iTerm2**

Fullscreen rendering is a research-preview mode of the Claude Code CLI with flicker-free drawing and mouse support. iTerm2 needs a few specific steps.

1. **Check how tmux is running.** Regular tmux inside iTerm2 works fine. Sessions started with `tmux -CC`, iTerm2's tmux integration mode, are incompatible: the mouse wheel does nothing there, and a double-click can corrupt the terminal state. Leave fullscreen rendering off in those sessions.

2. **Switch renderers.** Run `/tui fullscreen` in a conversation.

3. **Allow clipboard access.** Over SSH, Claude Code copies selections with OSC 52 escape sequences, which iTerm2 blocks until you permit them. Run `/terminal-setup` in iTerm2, or turn on Settings → General → Selection → Applications in terminal may access clipboard yourself.

4. **Learn the native-selection key.** Hold `Option` while you click and drag, and iTerm2 handles that selection itself, so `Cmd+C` works on it. The key differs elsewhere: Terminal.app uses `Fn`; VS Code, Cursor and Devin Desktop use `Shift`, or `Option` on macOS with `terminal.integrated.macOptionClickForcesSelection` enabled; most other terminals use `Shift`. Claude Code's on-screen hint shows the correct key, but over SSH or inside tmux it cannot always detect your terminal and lists candidate keys.

5. **Know what `Cmd+K` does.** In terminals that pass it through, `Cmd+K` acts like `Ctrl+L`, which redraws a garbled or partially blank display and keeps the conversation and your input. iTerm2 handles `Cmd+K` itself and clears its own screen. Claude Code detects this and repaints the conversation. To start a new conversation, run `/clear`.